The runbook at a small type foundry has blanks. Its Claude agent checks kerning files through a command-line process, and the person documenting the setup needs to know what applies when options are left off.

That process is `ant beta:worker poll`, the `ant` CLI's worker for self-hosted Claude Managed Agents environments. Two defaults belong in the runbook. `--workdir` names the directory that tools operate in and that tool calls are sandboxed to. It defaults to `.`, so an omitted flag means whichever directory the command was started from. `--max-idle` defaults to `60s`.

Stating the directory explicitly makes the result independent of where the command is launched:

```sh
ant beta:worker poll --environment-id env_... --workdir /workspace
```

The command also accepts `--unrestricted-paths` and `--log-format`. Run `ant beta:worker poll --help` for the description of those two flags and of `--max-idle`.